The `input_transformations` array sits at the top level of a Claude Messages API response, next to `usage`. It reports replayed thinking blocks that were dropped or that failed the preserved-thinking check. Every response from a thinking-capable model includes it when the request sends this beta header:

```http
anthropic-beta: thinking-binding-controls-2026-08-01
```

An empty array, `[]`, says that nothing was dropped and nothing failed. Otherwise the array has one entry per affected block. Leave the header out and the response has no such field, and any drop of a thinking block goes unreported.